**I edited my grading script partway through the `/claude-api hillclimb` loop. I can just paste a new hash into `harness_sha` myself, right?**

No. The `harness_sha` value in `_state.json`, the state file of the eval hill-climbing loop for Claude apps, should never be edited manually. The eval runner writes it when you run it with `--approve-harness`, so use that flag and let the runner fill in the field.

Its companion key, `harness_paths`, lists the files that make up the harness, meaning the code that runs and grades your eval:

```json
"harness_paths": ["eval/run-eval.mjs", "eval/grade.mjs"]
```

In this example the harness consists of a runner script and a grader script.